**Removing a finished Message Batch from the Claude API**

When a Message Batch has finished processing and you want to remove it, you need its ID and one HTTP request. Put the ID, a string, at the end of the batches path, in the position of the path parameter `message_batch_id`, and send the request with the DELETE method. Batches that haven't finished processing can't be removed this way until they've been canceled. The Claude API calls this operation Delete a Message Batch, and its route is:

```
DELETE /v1/messages/batches/{message_batch_id}
```